**`com.anthropic.models.beta.vaults`: what to import from it and below it**

`com.anthropic.models.beta.vaults` supplies `VaultCreateParams` for creating Claude Managed Agents vaults, the beta stores for MCP server credentials, in the Anthropic Java SDK. One level deeper, `com.anthropic.models.beta.vaults.credentials` supplies six classes: `CredentialCreateParams`, `CredentialUpdateParams`, and the MCP OAuth create, refresh, update and refresh-update params.

```java
import com.anthropic.models.beta.vaults.VaultCreateParams;
import com.anthropic.models.beta.vaults.credentials.CredentialCreateParams;
import com.anthropic.models.beta.vaults.credentials.CredentialUpdateParams;
import com.anthropic.models.beta.vaults.credentials.BetaManagedAgentsMcpOAuthCreateParams;
import com.anthropic.models.beta.vaults.credentials.BetaManagedAgentsMcpOAuthRefreshParams;
import com.anthropic.models.beta.vaults.credentials.BetaManagedAgentsMcpOAuthUpdateParams;
import com.anthropic.models.beta.vaults.credentials.BetaManagedAgentsMcpOAuthRefreshUpdateParams;
```